Passport & ID Photo, a plugin in the Claude marketplace, crops and sizes a photo from the user's MegaScenes library to one of several passport or ID formats. Its listing names these formats: US, EU/UK/Italy, Canada, India, China, Japan and Australia. The EU, the UK and Italy appear together as a single EU/UK/Italy entry.